Anthropic can ask a Claude Enterprise organization's security server for a verdict at three moments: ahead of inference on each governed request, ahead of running the tool calls in a model response, and ahead of storing a file covered by a file check. The second needs **Validate tool calls** turned on, and the third needs **Check files**. In Inference hooks these are the prompt, tool call and file frames, whose top-level `type` values are `"prompt"`, `"tool_call"` and `"file"`.